Viktor administers several repositories and is puzzled by one of them. He set it so that Claude looks at pull requests only on request, but Claude still reviewed a pull request that nobody had commented on. His other repositories behave as configured.

He should check whether that repository has a Claude Approvals policy file. In Claude Code Review, the **Review runs** setting (**Once after PR creation**, **After every push**, or **Manual (@claude review)**) normally chooses when pull requests get reviewed. A repository with a Claude Approvals policy file can depart from that setting in two directions: reviews can start that **Review runs** wouldn't start, and automatic reviews can stop.

The same check applies to the opposite symptom. If a repository set to **After every push** stops getting automatic reviews, a Claude Approvals policy file in it is one possible reason.